# Decision guide: the Zoom RTMS SDK or a manual WebSocket client

An app can consume Zoom RTMS media streams through the RTMS SDK or through its own WebSocket code. This guide draws on the RTMS troubleshooting document in the partner-built Zoom plugin, found in Anthropic's knowledge-work-plugins repository.

**Which platform will run the app?** On darwin-arm64 (Apple Silicon) or linux-x64, the SDK is supported. On Windows, darwin-x64 (Intel Mac) or linux-arm64, support does not exist yet, and the recommended workaround is the manual WebSocket implementation.

**Will the app handle both meetings and Video SDK sessions?** If so, the signature code needs the right identifier for each. The plugin's approach falls back from `meeting_uuid` to `session_id` and hands the result to the signing function along with the client ID, stream ID and client secret:

```javascript
const idValue = payload.meeting_uuid || payload.session_id;
const signature = generateSignature(clientId, idValue, streamId, clientSecret);
```

**Should the backend end the stream itself?** An app that finishes its work early need not wait for external stop events. It sends `STREAM_CLOSE_REQ`, a control message with `msg_type: 21` and the `rtms_stream_id`, over the signaling socket. Once `STREAM_CLOSE_RESP` acknowledges the request, local cleanup proceeds.

**What if RTMS returns an unfamiliar status code?** Code 40, `STATUS_INVALID_RTMS_SESSION_ID`, reports an invalid RTMS session ID. Code 43 reports an invalid transcript source language, and its name is written `STATUS_INVALID_MEDIA_TRANSCRIPT_SROUCE_LANGUAGE`, with "SROUCE" spelled exactly so.